An administrator who creates managed settings to block external browsing on a computer that gets no other Claude Code managed settings has two things to handle. On Windows, creating a managed settings file takes WSL sessions away from users until the administrator allows those sessions. And on a computer running the Claude Code desktop app in this situation, the blocking key `disableBrowserExternalNavigation` should be accompanied by `parentSettingsBehavior` with the value `"merge"`:

```json
{
  "parentSettingsBehavior": "merge",
  "disableBrowserExternalNavigation": true
}
```